A town council clerk describes next month's public session to the IT officer: the chamber's conference hardware must join, a few residents will call by telephone, and the whole thing should be broadcast on the council's video channel.

The IT officer's app uses the Zoom Meeting SDK on Windows, where three Windows-only objects cover this, as listed in the Zoom plugin's singleton hierarchy guide in anthropics/knowledge-work-plugins.

The chamber hardware falls to `IMeetingH323Helper`, obtained with `GetH323Helper()`, which integrates H.323/SIP room systems. Telephone callers fall to `IMeetingPhoneHelper`, obtained with `GetMeetingPhoneHelper()`, which handles PSTN dial-in and dial-out over the public phone network. The broadcast uses `IMeetingLiveStreamController`, obtained with `GetMeetingLiveStreamController()`, which streams to YouTube, Facebook or a custom RTMP destination.

```cpp
IMeetingH323Helper* h323Helper = meetingService->GetH323Helper();
IMeetingPhoneHelper* phoneHelper = meetingService->GetMeetingPhoneHelper();
IMeetingLiveStreamController* streamCtrl = meetingService->GetMeetingLiveStreamController();
```